**Q: Minimum body for creating a Datadog downtime?**

Send `POST /api/v2/downtime`. A downtime suppresses monitor notifications, and two of its attributes are required: `scope` and `monitor_identifier`. The datadog-api skill in Anthropic's claude-tag-plugins repository gives this example body:

```json
{"data":{"type":"downtime","attributes":{"scope":"env:prod","schedule":{"start":"...","end":"..."},"monitor_identifier":{"monitor_tags":["*"]}}}}
```

The `monitor_identifier` value takes one of two forms. Use `{"monitor_id":<id>}` to name a single monitor, or `{"monitor_tags":[...]}` to identify monitors by their tags. The `start` and `end` timestamps under `schedule` are ISO-8601 strings with a zero UTC offset. Note also that the attributes sit inside a `data` object whose `type` is `downtime`.